`write:members` lets an Enterprise Admin API key change member roles and create invites in Claude Enterprise, but it falls short for one role. Assigning the `managed` role requires `write:rbac_groups` on the key as well. This applies in both places the role can be set: a role change for someone who is already a member, and an invite for someone new.